**Can a plugin in my Claude Code marketplace start switched off?**

We have a noisy plugin that I'd like people to opt into. The author's `plugin.json` has it enabled by default, and I'd rather not edit their file.

**Answer:** You can do this from the marketplace side. Add the `defaultEnabled` boolean to the plugin's entry in `marketplace.json`:

```json
"defaultEnabled": false
```

This field decides whether the plugin starts enabled when the user hasn't set it in their `enabledPlugins` setting, and it defaults to `true`. The entry's value takes precedence over the value in `plugin.json`, so your `false` wins over the author's choice. It applies only while the user has no setting for that plugin in `enabledPlugins`.